**Mode indicators that a Claude Code status line can't always show**

Turning on vim mode makes Claude Code add a `vim` object to the status line JSON, and without it the key is missing. Starting with `--agent`, or having agent settings configured, likewise brings in `agent`. The reasoning effort level depends on the model in use: if that model doesn't support the effort parameter, the script receives no `effort` object. Each of the three needs a check before it is displayed.

```bash
jq -r '.effort.level // empty'
```